An invoicing product needs a custom log entry around every action Claude takes, and some actions should run only when the account is in good standing. The Go developer wants her own code between Claude's request and the action. A manual tool use loop in the Claude API's Go SDK fits custom logging and conditional execution.

It has four parts: define tools with `ToolParam`, check `StopReason` on each response, execute the tools yourself, and feed `tool_result` blocks back to the model. A definition uses a map for its schema:

```go
addTool := anthropic.ToolParam{
    Name:        "add",
    Description: anthropic.String("Add two integers"),
    InputSchema: anthropic.ToolInputSchemaParam{
        Properties: map[string]any{
            "a": map[string]any{"type": "integer"},
            "b": map[string]any{"type": "integer"},
        },
    },
}
tools := []anthropic.ToolUnionParam{{OfTool: &addTool}}
```

Requests go through `client.Messages.New`, and `resp.ToParam()` is appended to the history before tool calls are processed.